A wedding-planning app displays the agent's running commentary while it compares venues. After a switch to Claude Opus 5.5 on Claude Managed Agents (beta), some of the longer notes vanish and the panel shows blank gaps.

On some models, such as Claude Opus 5.5, longer text that the agent writes between tool calls might not reach the client. Where an `agent.message` event was expected, the stream delivers an `agent.thinking` event, and that event has no text to display.

The remedy is in the prompt. Any product that shows these progress updates to users should prompt the agent to keep each one to a short sentence, for example by adding this line to the agent's `system` string: "Keep each progress update between tool calls to one short sentence." Check these updates before updating the live agent's model.